**Can the Claude Android app clear out a batch of conversations, or do I need a computer for that?**

No computer is needed, because Claude for Android can delete multiple conversations at once. On consumer products such as Claude Free and Claude Pro, the steps are:

1. Open the side menu and tap "Chats," "All chats," or "View all." If none of these appears, tap "Search."
2. Touch and hold a conversation to select it.
3. Tap any other conversations you want to delete.
4. Tap the trash icon, then tap "Delete" in the confirmation prompt.